# A conversation about a twelve-step prompt

Two engineers were looking at a prompt that asks Claude Sonnet 4.6, with adaptive thinking on, to find and fix bugs in date-handling functions through the Claude API.

**Junior:** I wrote twelve numbered steps so that Claude reasons in the right order. Is more detail better?

**Senior:** Often it isn't. On current Claude models, meaning Claude 4.6 and later and Claude Haiku 4.5, a general instruction like "think thoroughly" often gives better reasoning than a hand-written plan. The reasoning Claude produces frequently goes beyond what a person would have prescribed.

**Junior:** Then how do I teach it our method for these bugs?

**Senior:** Show it. Multishot examples, which are several worked cases placed in the prompt, shape how Claude approaches similar problems in its own thinking blocks. Give each case three parts:

```text
Problem: add_month() fails for January 31.
Method: list the boundary dates, then trace each through the function.
Expected answer: clamp the day to the last day of the target month.
```

**Junior:** And for catching mistakes?

**Senior:** End with a self-check: "Before you finish, verify your answer against [test criteria]." Fill the brackets with your boundary cases. That catches errors reliably, and coding and math benefit most.

**Junior:** We may try Claude Opus 5 next quarter. Does the same prompt carry over?

**Senior:** Remove the self-check line for that model. Claude Opus 5 verifies its work well without being asked, and the instruction can cause over-verification, which costs extra tokens and latency.